**/interview-prep (Claude Cowork Human Resources plugin)**

`/interview-prep` is one of the skills in the Human Resources plugin for Claude Cowork. Its listed function is to draft the external job description from an approved role spec. The input is therefore a spec that has been approved, and the output is the job description meant for an external audience. A separate skill in the same plugin, `/recruiting-pipeline`, produces the role specification itself.